**Q: There's an "Approved normalizations" heading in our Claude for Manufacturing profile. Who writes to it?**

The `data-consolidate` skill does. In the Claude for Manufacturing plant config profile, `### Approved normalizations` sits directly below the ERP scope section, the part that records things like the plant's subsidiary, locations and parts and which cost field means what. `data-consolidate` appends to `### Approved normalizations` on each yes. Like the profile's other headings, this one is part of the contract in `config-profile.md`, so its name is not editable per plant.